Claims marked 🔴 Cut come first in the claim-by-claim output, followed by those marked ⚠️ (Needs substantiation or Needs rewording), and last those marked ✅ Fine. Alongside that call, each entry records the exact quote, the type (specific factual, comparative, implied or absolute), whether substantiation is on file (yes with a link, no, or unknown), alternative phrasing that keeps the energy, and a one-line reason. This is the format Claude is told to use by marketing-claims-review, a skill in the product-legal plugin of Anthropic's claude-for-legal repository.